Greenhouse growers use a plant disease diagnosis chat in which Claude thinks through the symptoms before each reply. Its developer wants to set how much of that old reasoning is carried forward, and expects a long list of settings to learn.

The Claude API handles this with thinking block clearing, the `clear_thinking_20251015` strategy of context editing, which is in beta behind the header `context-management-2025-06-27`. It has a single option. `keep` decides how many recent assistant turns hold on to their `thinking` blocks, and its default is `{type: "thinking_turns", value: 1}`. Two forms are accepted: a `thinking_turns` object whose value N must be greater than 0, or the string `"all"`.

```python
response = client.beta.messages.create(
    model="claude-opus-5-6",
    max_tokens=16000,
    messages=[{"role": "user", "content": "My tomato leaves have yellow spots."}],
    betas=["context-management-2025-06-27"],
    context_management={
        "edits": [
            {
                "type": "clear_thinking_20251015",
                "keep": {"type": "thinking_turns", "value": 3},
            }
        ]
    },
)
```

This Python request retains thinking for the last three assistant turns.